**How far a Cowork shell command can reach**

A Cowork task that runs on your computer doesn't execute its shell commands directly on that computer. Claude runs them in a virtual machine (VM), and your network settings determine which hosts the commands can contact. Being reachable doesn't always mean being writable, because some of those hosts are download-only in a task.

On individual plans, the controls are in **Settings > Capabilities**. The first is a switch, **Use the internet while making files**. When it is on, clicking **Manage** next to **Allowed websites** lets you set **Which sites to allow**. The Free plan shows the switch without **Allowed websites**.

Together these controls give four levels of access, each wider than the one before:

1. With **Use the internet while making files** off, commands can reach `anthropic.com` and `claude.com` hosts and nothing else.
2. With **Which sites to allow** set to **None**, they can reach those hosts and the domains listed under **Add a website**. The name can mislead, since the domains you add yourself are still reachable.
3. With **Standard download sites only**, they keep everything from the previous level and gain common package registries and `github.com`.
4. With **Any website**, they can reach any host, unless your organization applied the HIPAA configuration.

Team and Enterprise plans have the same four levels under different labels, chosen by an admin for the whole organization: **Allow network egress** off, then **Domain allowlist** set to **None**, **Package managers only** or **All domains**, with extra domains entered under **Additional allowed domains**.